**Sourcegraph and Claude: Two Uses in One Company**

Sourcegraph is a small software company in North America that works in code intelligence, meaning tools that let developers search and navigate code across an entire codebase. Its products help developers search, understand and automate changes in large codebases, and the company keeps a focus on open-source sustainability and community engagement.

Anthropic's Claude Enterprise case study describes Claude in two roles at Sourcegraph. The first is in a product: Claude powers Cody, Sourcegraph's AI coding assistant. The second is in the company's own work, where Sourcegraph used Claude for Work to turn feedback from its community into insights that the product team could act on.

The second role answered a problem described by Justin Dorfman, Open Source Community Manager at Sourcegraph. In his words, "there was a disconnect between the community and our product team. To reduce churn and increase retention, we need to listen to our customers." Churn is the loss of existing customers, and retention is keeping them. Dorfman also connected listening to the company's commercial side, saying of customers: "They’re crucial for gauging developers’ use of AI, which informs our enterprise offerings."

The case study credits Claude for Work with three results at Sourcegraph. Analysis of community feedback became faster. The product team grew more responsive to what users needed. Competitor sentiment analysis, the study of how users feel about competing companies, became simpler.